Inés runs events marketing. Whenever she needs a summary or a draft, she copies half a Slack conversation into a separate chat window, waits, and pastes the answer back for her team. Context gets lost in both directions.

Claude Tag fits this work because it runs in the Slack channels where marketing already happens: an intake channel where other teams post requests, a campaign channel during a launch, or the channel where lead numbers get discussed. A prompt is simply a Slack message that tags `@Claude`. Inés pastes it in the channel where the work lives:

```text
@Claude catch me up on this channel since Monday: what got decided, what's still open, and anything waiting on marketing.
```

Claude posts its progress in that thread, and the result lands in the same thread. What comes back depends on the prompt, such as a recap, a send-ready draft or a list of CRM records.